What is the least that has to sit at the top of the file? Ingrid, a museum educator writing her first Claude skill for tour scripts, has seen examples with many settings and wants only the mandatory ones.

Two fields are required, according to Anthropic's Complete Guide to Building Skills for Claude. They go in the YAML frontmatter of SKILL.md, the block of fields enclosed by `---` delimiters:

```yaml
---
name: skill-name-in-kebab-case
description: What it does and when to use it. Include specific trigger phrases.
---
```

The name is in kebab-case: hyphens between words, no spaces and no capitals. The description states what the skill does and when to use it, and it includes specific trigger phrases. Fields such as license, allowed-tools and metadata are optional, so Ingrid can leave them out. She names hers tour-script and writes a description with phrases like "draft a gallery tour".